**Deciding what transcript shape downstream code needs**

Code that consumes a Zoom Scribe transcript may expect `text_display`, may expect segments, or may need word-level timings, and a developer should decide which. Whether channel separation or diarization is required is another question to answer before the integration ships. The Zoom plugin for Claude groups both decisions in its Scribe runbook, a preflight checklist used before deep debugging, under the name post-processing contract.